Camila's team runs Claude Code on Amazon Bedrock. Partway through a task, she gets a message that names a model and says it "cannot determine the safety" of a command. She rewords her request, thinking the command was judged dangerous, and the message returns.

The message comes from auto mode, the permission mode in which a classifier model reviews actions before they run. That wording means a request to the classifier failed. It is separate from the notice that auto mode is unavailable.

Such failures are usually transient. Amazon Bedrock is the exception worth knowing: there the failure can keep repeating until the account is able to invoke the model named in the message. Since Camila sees it again and again, she should note that model name and find out whether her account can invoke it. Claude Code's error reference lists the causes and remedies.